Who runs the far end of an MCP tunnel on Claude Platform, a feature in research preview? Anthropic provisions and controls the tunnel itself, and Cloudflare operates the network beneath it. The cloudflared connector in your network reaches that far end by dialing port 7844, TCP and UDP, at addresses in `198.41.192.0/19` and `2606:4700:a0::/44`. The Cloudflare servers at those addresses are the tunnel edge, also called the edge or the Anthropic-operated tunnel edge.